A cost basis calculation in TRES Finance can run into negative balances, missing fiat values, circular transfers and similar problems, which the platform records as financial issues. Each record carries fields including `type`, `severity`, `message` and `balanceImpact`, plus the nested `assetClass`, `internalAccount`, `tx` and `subTx` objects, and a `totalCount` accompanies the results. To retrieve them, the tres-cost-basis skill in the TRES Finance plugin for Claude Code calls a GraphQL query named `financialIssue`:

```graphql
financialIssue(limit: $limit, offset: $offset, severity: $severity)
```